Integrations and advanced Research became available in beta on May 1, 2025 on the Max, Team and Enterprise plans, and Anthropic said they would soon be available on Pro. Integrations connects apps and tools to Claude, and advanced Research is the deeper mode of Claude's Research capability. On the same date, web search became globally available on all Claude.ai paid plans.